**New here. I already set up connectors on my claude.ai account. Are those the same ones that Claude uses in our Slack channels?**

They're two separate things. A Claude Tag connector is applied to a channel by an admin, and it authenticates Claude itself with a service account. A personal connector lives on your own claude.ai account. Your personal connectors work when you message Claude in a one-to-one DM in Slack. Claude can also use them in a channel, with two limits: only for your own tasks, and only after you allow it. Until you do, a channel session relies on what the admin applied to that channel.